**Glossary for a repository-backed Managed Agents session (Python SDK)**

**Agent.** The persistent, versioned object in Claude Managed Agents that holds the model, system prompt and tools. It carries no repository.

**Session.** A run of an existing agent, made with `client.beta.sessions.create(...)`. The codebase is specified here, in a `resources` list passed alongside `agent`, `environment_id`, `async_tools` and `title`.

**`github_repository`.** The resource type that gives a session a GitHub codebase:

```python
import os

session = client.beta.sessions.create(
    agent={"type": "agent", "id": agent.id, "version": agent.version},
    environment_id=environment.id,
    async_tools={"type": "enabled"},
    title="Code review session",
    resources=[
        {
            "type": "github_repository",
            "url": "https://github.com/owner/repo",
            "mount_path": "/workspace/repo",
            "authorization_token": os.environ["GITHUB_TOKEN"],
            "checkout": {"type": "branch", "name": "main"},
        }
    ],
)
```

**`url` and `mount_path`.** The repository's address, and the path where it is mounted, such as `/workspace/repo`.

**`authorization_token`.** The credential for the repository, read from the process environment as `os.environ["GITHUB_TOKEN"]`.

**`checkout`.** The selector for what to check out; `{"type": "branch", "name": "main"}` picks the `main` branch.

**`configs`.** A list inside the agent's built-in `agent_toolset_20260401` entry that enables or disables single tools by name. The value `[{"name": "web_fetch", "enabled": False}, {"name": "web_search", "enabled": False}]` turns off both web tools.

**Custom tool.** An entry in the agent's `tools` list marked `"type": "custom"`, with a `name`, a `description` and an `input_schema`. An example is `run_tests`, described as "Run the test suite".

**`input_schema`.** The JSON Schema for a custom tool's input. For `run_tests` it is `{"type": "object", "properties": {"test_path": {"type": "string", "description": "Path to test file"}}, "required": ["test_path"]}`.